Lena, a QA engineer, asks Claude in Slack about `acme/data-pipeline` and gets a reply that the repository isn't configured. She rewords the question twice and receives the same answer.

Rewording won't help. In Claude Tag, this reply means the GitHub repository wasn't granted for the channel she is posting in. Grants are made per channel by an admin, so Lena asks an admin to verify GitHub access for this one.

Once the grant changes, she should not continue in the old thread. She starts a fresh thread and names the repository in its first message, because a session begins with nothing checked out and clones a repository when the request names it:

```text
@Claude in acme/data-pipeline, did the export retry behavior change recently? Find the commit that changed it, when it landed, and who wrote it.
```